Two hours is the look-back window for finding changes that preceded a shift in CI test failure rate. Four kinds of change belong on the list: runner-image updates, merges to pipeline definitions, config or flag changes, and deploys of CI-infrastructure services. They are gathered from deploy records and recent merges to ci/ paths:

```
(sources: {{deploys}}, {{code}} — recent merges to ci/ paths)
```

This step is the "Timeline" check in `test-failures.md`, a worked example with fictional content in Anthropic's On-Call Kit.